**Q: My app wraps Claude, and the system prompt firmly says to discuss only our product. That makes the offering non-promptable, correct?**

Not by itself. On Claude Platform, an offering counts as non-promptable only when it has limits that your product enforces. A system prompt, meaning the instructions you write for Claude, contributes to that, but a prompt with nothing behind it falls short.

Your product must also constrain at least one side of the exchange: what end customers are able to send, what they are able to see, or both. One example on the output side is having Claude return product IDs through structured outputs, which your code then looks up, so customers see your data instead of Claude's free text.